**Where the MCP tunnel setup output lands on the host**

Output from the `setup` service of a Claude Enterprise MCP tunnel goes to `/data` inside the container, as these excerpts from the reference Docker Compose file show:

```yaml
x-hardening: &hardening
  user: "65532:65532"

services:
  setup:
    command:
      - --output=dir:/data
    volumes:
      - ./data:/data
```

On the host, that path corresponds to a folder with mode `0700` whose user and group are both `65532`, identical to the IDs that the containers run as. It is the `data` folder, created earlier with `sudo install -d -m 0700 -o 65532 -g 65532 data`.